Orange, a manga startup that produces English translations of digital manga, gained efficiency after adopting Claude for localization, the work of adapting a book for readers of another language. Anthropic's case study of Orange puts the result at 5-7x efficiency improvements. The baseline for that figure is the set of processes Orange already had in place.